The "Meeting Join Fails" checklist in the Zoom plugin's troubleshooting guide for the Windows Meeting SDK has six items. The meeting number must be correct, at 10-11 digits. The password must be correct if the meeting requires one. The app must have authenticated successfully before it tries to join. The meeting must be active, meaning that the host has started it, and it must not have reached capacity. Finally, an app that authenticates with a JWT token must use the `SDK_UT_WITHOUT_LOGIN` user type.